**Run threads: the 64 ceiling and the child-thread exemption**

Run threads are the session threads in which a workflow run's agents work in Claude Managed Agents (beta). One run, meaning one execution of an agent-written workflow program, has up to 64 of them working simultaneously. Once that many are busy, the run holds off creating another until one finishes. The API doesn't guarantee the number 64. These threads are exempt from the session's child-thread limit.